**Q: How does the Bio-Research plugin's ideation workflow turn a rough idea into something I can plan around?**

That happens in Phase 5, Idea Refinement and Output, of the Intuition Pumps workflow in the scientific-problem-selection skill of Anthropic's Bio-Research plugin. The skill tells Claude to help the user through four steps:

1. **Crystallize the idea:** state the biological question, the technical approach and what is novel.
2. **Articulate fixed versus floating parameters:** separate what must remain constant from what can flex if obstacles arise.
3. **Identify key assumptions:** list what must be true for the project to work, and which assumptions concern biology versus technology capabilities.
4. **Sketch alternative paths:** define a Plan B if the primary approach fails, and consider whether the project can be designed to succeed regardless of outcome.